**When batching won't lift a Claude model's output maximum**

A job that needs 80K output tokens is too large for two Claude models even in batches, because their maximum is 64K and the extended output batches beta isn't offered for them. Those two are Claude Haiku 4.5 and Claude Opus 4.5. A job that needs 200K is likewise out of reach on three 128K models that lack the beta: Claude Mythos Preview, Claude Sonnet 5.6 and Claude Opus 5.6.